**Q: We have `except ProcessError` blocks all over our Python Agent SDK codebase. I assume `ResultError` will slip past them as an uncaught exception once we upgrade, so do we need to rewrite every handler?**

No rewrite is needed. In the Python Agent SDK (`claude-agent-sdk`), `ResultError` subclasses `ProcessError`, so an existing `except ProcessError` handler also catches it. `ProcessError` covers failures of the Claude Code process, and `ResultError` (version 0.2.140 or later) is the narrower case where the process exits because the run ended with an error result message. To treat that case separately, put its handler first:

```python
# inside an async function
try:
    async for message in query(prompt="Create a Python web server"):
        print(message)
except ResultError as e:
    print("error result:", e.subtype)
except ProcessError as e:
    print("process failed:", e.exit_code)
```